**Q: My sortable table for a Claude eval went blank once a model reply contained `</script>`. The rows live in an inline JSON blob. How do I fix this properly?**

Two rules apply when a custom eval or hillclimb page carries JSON inside a `<script>` block. At build time, write each `<` as `\u003c`, so nothing in the data can be read as a tag. In the browser, render values with `textContent`, never `innerHTML`.

```js
// build script
const blob = JSON.stringify(rows).replace(/</g, "\\u003c");

// in the page
td.textContent = value;
```

Be careful what goes into the blob as well. In a hillclimb, never embed a transcript, artifact or judge explanation from the held-out test split; link to the file instead.